After an acquisition, an airline's crew-briefing assistant must move off its current hosting, and the architects are comparing clouds. Their one fixed requirement is that Claude's answers keep appearing progressively, and they have a hand-written parser for plain server-sent events (SSE).

Streaming messages, the incremental delivery of Claude Messages API responses, has stable status on these platforms:

- Claude API
- Claude Platform on AWS
- Amazon Bedrock
- Amazon Bedrock's `bedrock-runtime` endpoint
- Claude Models on Google Cloud (Anthropic managed)
- Claude Models on Google Cloud (Google managed)
- Microsoft Foundry

One option carries a caveat. The `bedrock-runtime` endpoint does not stream plain server-sent events, even though streaming is stable there. The architects can count progressive output as available on all seven, but they can't assume that their SSE parser will read output from `bedrock-runtime`.